**Getting LLM completions in a new MCP implementation**

When a new Model Context Protocol (MCP) implementation needs a completion from a language model, it should integrate with an LLM provider's API directly. The protocol itself defines no successor mechanism for routing such completion requests through the MCP client. The client feature that this advice supersedes is called sampling, and MCP marks it deprecated as of version `2026-07-28`.